A retail bank's platform engineer manages cloud permissions for an internal code-migration agent. She has to request the right access for whoever will apply for Anthropic's safeguards program, but the team hasn't settled on AWS or Google Cloud.

The roles required to apply for Enterprise Frontier Safeguards (EFS, in beta) depend on the platform:

- **Claude Platform on AWS:** the Admin role in the Claude Console, which the applicant selects when signing in from the AWS Console.
- **Claude Models on Google Cloud (Anthropic managed):** `roles/claude.admin` on the Google Cloud project whose Claude organization applies. This role lets the applicant open the Console from Google Cloud.

One requirement is shared. On both platforms, the applicant also needs the Organization Admin role in each Claude organization that the company already linked in the Verification Portal, Anthropic's site for applying to programs.